**When skills are off in Claude**

Skills are the Claude feature that saves a workflow, such as a first review of an NDA against a playbook, so it can be run again. They may be turned off for you. In that case, keep the first message you sent to request the NDA review, and reuse it for later agreements in place of a saved skill like `nda-first-review`.